Courses and use case guides both help people build with Claude, and they do so in different ways. The Courses at https://academy.claude.com/courses are lessons that proceed step by step. The use case guides are in-depth production guides, and their subject is the building of common use cases with Claude. Their overview is at https://platform.claude.com/docs/en/about-claude/use-case-guides/overview.